A path such as `/v1/organizations/claude_tag/bundles/{bundle_id}/credentials/{credential_id}` holds two IDs, but the Anthropic Go SDK method for it accepts just one positional string, the item's own ID, next to a params struct. That pattern covers `Get`, `Delete` and any existing `Update` on the beta Claude Tag bundle resources `Credentials` (`credentialID`), `Domains` (`domainID`) and `Targets` (`targetID`). The bundle's ID is the positional argument only for `New` and `List` on those resources.

```go
client.Beta.Organization.ClaudeTag.Bundles.Credentials.List(ctx, bundleID, listParams)
client.Beta.Organization.ClaudeTag.Bundles.Credentials.Update(ctx, credentialID, updateParams)
client.Beta.Organization.ClaudeTag.Bundles.Targets.Delete(ctx, targetID, deleteParams)
```